**The shape of the model × effort surface in a Claude cost search**

A team lowering the cost of a Claude API app, with an eval to measure quality, has two large levers: the model tier and the effort setting. They are searched together as one surface. Rows hold model tiers ordered by capability, with the strongest on top, and columns hold effort notches from low to high. Each cell is one configuration.

Quality rises, weakly, along both axes. If the team fixes a quality floor before measuring, the cells that clear it gather in an upper-right region, and the cheapest acceptable cell sits near that region's lower-left boundary. A staircase walk traces this boundary: it begins at the top-left cell and moves monotonically, visiting roughly (tiers + effort notches) cells. A full factorial grid needs (tiers × effort notches) cells and pays for all of them, most in the expensive corner that the walk skips.

Two regularities support the walk. Within a row, more effort costs more, which was measured in every row of both programs behind the method. At fixed effort, a higher tier gives higher quality, which held in every measured pair. The second is load-bearing and belongs in the written plan by name. Where it bends, the walk prunes cells it should have kept, and catching that is part of the job of the registered confirm, the confirmation check committed to in advance.

Cost has no matching guarantee between rows. The measured cost bands of different tiers can overlap, so a cell's tier alone does not say whether it is cheaper than a cell in another row.